**What keeps Claude Code analytics off when gateway login is forced**

Forced gateway login in managed settings was, by itself, no longer enough to switch analytics off before sign-in as of Claude Code 2.1.251 (August 28, 2026). The same held for managed settings that could not be read. Once the user had signed in to the gateway, analytics stayed off. The other way they stayed off under this release was through `DISABLE_TELEMETRY`.